**Configurable flags versus lighter-touch: how do `/semester-handoff` memos differ?**

These are two of the supervision styles that a law school clinic can set in the legal-clinic plugin of Anthropic's claude-for-legal repository, and they differ in the memo's marking and in how review happens.

With configurable flags, each handoff memo carries the line "CHECK WITH [PROFESSOR] BEFORE RELYING". The professor's review is informal, and checking in is the student's responsibility.

With lighter-touch, memos carry the standard AI-assisted label, and the professor reviews them through the structure the clinic already has.

Under either style, a case-closing memo still needs the professor's sign-off before the case is marked closed.